**My Claude API PDF requests suddenly return `organization_media_urls_disabled`. I assume my link is broken?**

The code points to an organization setting, so the link is not what it is reporting. An organization admin can turn off PDFs by URL in the Claude Console, and after that any request referencing a PDF by URL fails with `organization_media_urls_disabled`.

Two other ways of supplying the PDF remain. You can send it as base64 data, or upload it with the Files API and reference its `file_id`. In Python, the base64 version of the `document` content block looks like this:

```python
import base64

with open("document.pdf", "rb") as f:
    pdf_data = base64.standard_b64encode(f.read()).decode("utf-8")

block = {
    "type": "document",
    "source": {
        "type": "base64",
        "media_type": "application/pdf",
        "data": pdf_data,
    },
}
```